**Worked example: one request in Claude Code, from prompt to result**

A developer types: "Find out why the checkout tests are slow and suggest a fix." The prompt names no tools, and it doesn't have to. For the most part Claude selects among its built-in tools itself, and the developer only spells out names such as `Bash` or `Agent` when setting permissions or other configuration.

**Step 1: a clarification.** The project has several test suites, so suppose Claude needs a decision. It calls `AskUserQuestion`, which displays a multiple-choice question, here offering "Unit tests" and "Integration tests". The developer could select one. Wanting something narrower, she chooses the `Other` row and types "only the payment integration tests".

**Step 2: delegation.** Claude uses the Agent tool to spawn a subagent, a helper with a separate context window. No permission prompt appears at launch. Claude Code applies the permission rules to the tool calls the subagent makes as it works.

**Step 3: the result.** The subagent works through the task autonomously. The parent conversation receives only its final result and never sees the individual calls or outputs along the way.

**Step 4: tightening the setup.** The developer decides that future investigations should be shorter and more contained. She makes these changes:

- In the subagent definition, she sets `maxTurns` to cap the number of turns.
- In the same definition, she narrows the `tools` field and leaves Bash off it.
- In settings, she adds deny rules for anything else the subagent should not reach.